The health overlay is one of the sector-specific regime lists in the launch-review skill of Anthropic's product-legal plugin (claude-for-legal repository). For a launch involving health, it tells Claude to surface HIPAA (if the company is a CE or BA), FDA SaMD / clinical decision support / general wellness exemption, state health-privacy laws (WA MHMDA, NV SB 370, CT HIPAA-analog) and the FTC Health Breach Notification Rule for non-HIPAA entities.